Teams that store incident write-ups outside the Slack channel, whether by convention or by one person's preference, get the document written in that location and just a link in the channel. Otherwise the default is a pin: the postmortem takes over from the investigation status pin as the last pinned post of the incident, unless the person asks to skip pinning. Corrections are applied to that same post rather than to new copies. This is how the `incident-postmortem` skill of Anthropic's claude-tag-oncall plugin handles placement.